Chiara, a web developer, attaches design mockups and large spreadsheets to her messages while Claude works on her staging server. Weeks later her home directory there is nearly full, though she closed those sessions long ago.

The attachments are still on the server. In a Claude Desktop SSH remote session, files that a user attaches to a message are stored on the host, in the SSH user's home directory:

```
~/.claude/uploads/<session-id>/
```

These files are not removed when the session ends. The path includes the session's ID, so Chiara can look through `~/.claude/uploads/` on the host to see what past sessions left behind, and she shouldn't count on ending a session to free that space.